In the Go SDK, `BetaManagedAgentsAgentToolConfigParamsUnion` wraps a per-tool override for the Claude Managed Agents toolset `agent_toolset_20260401`. It has eight arms, one for each built-in tool: `OfBash`, `OfRead`, `OfWrite`, `OfEdit`, `OfGlob`, `OfGrep`, `OfWebFetch` and `OfWebSearch`. You assign the arm for the tool you are configuring a pointer to that tool's config type. Below, `...` stands for the fields you fill in.

```go
BetaManagedAgentsAgentToolConfigParamsUnion{OfWebFetch: &anthropic.BetaManagedAgentsWebFetchToolConfigParams{...}}
```